**Changing Claude's voice or speed on a phone**

To hear Claude in another voice or at a different speed on iOS or Android, begin from inside a spoken conversation in the Claude app. Look to the top right corner of the screen, or to the bottom left in some chats on iPhone, and then select the preferred voice and speed. The control to tap is the gear that appears while voice mode is running.